A former software engineer, now in law school, opens her deck file in a text editor and wants to know what each line means. Cards made by the flashcards skill in the law-student plugin (anthropics/claude-for-legal) follow one markdown template:

```markdown
### Card [N]
**Q:** [question — one concept, one card]
**A:** [answer — the rule, one or two sentences]
**Source:** [outline section, casebook page, class note date]
**Bucket:** new
**Last reviewed:** —
**Next review:** [today's date]
**Notes:** [optional — distinctions, exceptions, traps]
```

Q tests a single concept, and A states the rule in one or two sentences. Source points back to an outline section, casebook page or class note date. Bucket, the card's review stage, starts at `new`. Last reviewed begins empty, and Next review is set to the day of creation. Notes is optional and holds distinctions, exceptions and traps.